**Reacting to authentication and MCP input requests in Claude Code**

When an MCP tool needs input, a Claude Code Notification hook can respond by running a command. Notification hooks fire on the notifications Claude Code sends and are narrowed by a matcher value. According to the hooks reference in the claude-code-setup plugin's claude-automation-recommender skill, the value for an MCP tool asking for input is `elicitation_dialog`. A successful authentication has its own value, `auth_success`. This entry plays a sound in the MCP case:

```json
{
  "matcher": "elicitation_dialog",
  "hooks": [
    {
      "type": "command",
      "command": "afplay /System/Library/Sounds/Ping.aiff"
    }
  ]
}
```